**Which credential can write project tags**

Before a script can set or remove tags on a Claude project, it needs a credential that the Update Project Tags endpoint accepts. That credential is an Admin API key created at the organization level. When choosing a key for this job, check its scopes: the one required is `write:project_tags`. The endpoint is part of Claude's Admin API for project tags, currently a beta for eligible Claude Enterprise organizations.